**Design note: memory stores in a per-session sandbox, from startup to shutdown**

This design covers Claude Managed Agents (beta) sessions that run in self-hosted containers, one per session, with a Python SDK worker and memory stores.

**Credential.** Anthropic can issue a session-specific credential with each claimed work item, in the `secret` field (`Secret` in C# and Go). A worker given one authenticates with it, and memory stores can't be mounted without it. Our launcher delivers it as `ANTHROPIC_WORK_SECRET`.

**Startup.** The entrypoint imports `EnvironmentWorker` from `anthropic.lib.environments`. The client carries no credential, because `handle_item()` with an empty argument list reads the forwarded `ANTHROPIC_*` variables and uses the secret.

**Shutdown.** Stopping the container should leave time for the worker to upload modified memory files and remove the store directories. Canceling the handler task allows that, so both signals are wired to `task.cancel`:

```python
async with AsyncAnthropic() as client:
    worker = EnvironmentWorker(client, workdir="/workspace")
    task = asyncio.create_task(worker.handle_item())
    loop = asyncio.get_running_loop()
    for signum in (signal.SIGINT, signal.SIGTERM):
        loop.add_signal_handler(signum, task.cancel)
    with contextlib.suppress(asyncio.CancelledError):
        await task
```

This fragment belongs in an async function and also imports `asyncio`, `contextlib`, `signal`, and `AsyncAnthropic` from `anthropic`.

**Failure mode.** A worker lacking both a usable secret and an environment key executes no tool calls and exits with an error. A worker older than Python SDK 1.5.0, which can't run on the secret alone, ends the same way. The message refers to the environment key, but operators should leave that key on the host. The runbook steps are to verify the worker's version and to confirm that the secret arrives in the sandbox.